A tutoring app written by Tomás stores an identifier for every student conversation. When a student returns the next evening, he wants Claude to still know what was said, such as a number it was told to remember. His code runs on TypeScript Agent SDK 0.2.x.

In the V2 session API, `unstable_v2_resumeSession` reopens an existing session. It takes the session ID as a string, plus an options object with `model` (additional options are supported), and returns an `SDKSession`. He then uses `send()` and `stream()` as on a new session:

```typescript
await using resumedSession = unstable_v2_resumeSession(sessionId!, {
  model: "claude-opus-4-7"
});

await resumedSession.send("What number did I ask you to remember?");
for await (const msg of resumedSession.stream()) {
  console.log(msg);
}
```

`await using` requires TypeScript 5.2+. The function is unsupported and was removed in Agent SDK 0.3.142, where `options.resume` on `query()` does this job.